A machine shop's programming assistant runs a long job, and partway through it should hand the machinist a few lines of G-code for a test cut. The developer hopes that the running status line can carry the snippet.

That line is fed by progress updates, the short notes Claude writes between tool calls (a Messages API beta, `thinking-display-updates-2026-08-18`, on models such as `claude-opus-5-5`). The text of a progress update is a summary, which suits status but not code. When people need exact text partway through a task, give Claude a custom tool that sends a message. The developer defines it in `tools`, picks its name, and displays the input whenever Claude calls it:

```python
{
    "name": "send_message",
    "description": "Show exact text, such as code, to the machinist.",
    "input_schema": {
        "type": "object",
        "properties": {"text": {"type": "string"}},
        "required": ["text"],
    },
}
```

Progress updates remain useful for lines about what was checked.